How many opt-in flags does a crossword-construction tool need before Claude will fill a grid at `high` effort and then polish a clue at `low`? Its author expects several.

Per-message effort, which changes the effort level mid-conversation through an empty `system` message, requires one beta header: `mid-conversation-output-config-2026-07-01`. Beta headers give access to experimental features and new model capabilities before they join the standard API. In the Python SDK on the Claude API, the value goes in `betas`:

```python
response = client.beta.messages.create(
    model="claude-opus-5-6",
    max_tokens=4096,
    output_config={"effort": "high"},
    messages=[
        {"role": "user", "content": "Suggest a theme entry for 17-Across."},
        {"role": "assistant", "content": "TIDALWAVE"},
        {"role": "system", "content": [], "output_config": {"effort": "low"}},
        {"role": "user", "content": "Write a short clue for it."},
    ],
    betas=["mid-conversation-output-config-2026-07-01"],
)
```

Without the header, the request fails with a 400 error. The feature works on select models only, and Amazon Bedrock (`bedrock-runtime`) takes the value in the request body's `anthropic_beta` array instead.